Changing an existing ClaudeTag Slack channel, Slack workspace or bundle, or Claude Code managed settings for role-based access control (RBAC) groups, is an HTTP POST; PUT and PATCH are not used. Collections of these resources are paged by cursor. In the Anthropic Go SDK's beta organization services, the POST changes are the `Update` and `Set` methods, and the paged reads are `List` methods that return `pagination.PageCursor`.

```go
// POST /v1/organizations/claude_tag/slack_workspaces/{id}
workspace, err := client.Beta.Organization.ClaudeTag.SlackWorkspaces.Update(ctx, id, updateParams)

// returns *pagination.PageCursor[anthropic.BetaClaudeTagSlackChannel]
page, err := client.Beta.Organization.ClaudeTag.SlackChannels.List(ctx, listParams)
```